Producing a local wheel of the Claude Agent SDK for Python that already contains the Claude Code CLI takes two steps in the project's repository. First come the build dependencies, and then the build script at `scripts/build_wheel.py` is run:

```bash
# Install build dependencies
pip install build twine

# Build wheel with bundled CLI
python scripts/build_wheel.py
```

For the full list of flags that the script accepts, run `python scripts/build_wheel.py --help`.